**Where Cowork plugins were stored at launch**

Cowork plugins, Anthropic's bundles of skills, connectors, slash commands, and sub-agents for Claude, were saved locally to the user's machine at the time plugin support was announced. Anthropic said then that better support for org-wide sharing and management was coming "in the weeks ahead," and it gave private plugin marketplaces as an example of that planned support.